# Self-test: reading the Acme Insurance prompt code

The exercises below use Anthropic's Claude API support chatbot example, written in Python for Claude Opus 5.6. Its `config.py` defines a role string, `IDENTITY`, that begins "You are Eva", and it builds the task prompt this way:

```python
TASK_SPECIFIC_INSTRUCTIONS = " ".join(
    [
        STATIC_GREETINGS_AND_GENERAL,
        STATIC_CAR_INSURANCE,
        STATIC_ELECTRIC_CAR_INSURANCE,
        EXAMPLES,
        ADDITIONAL_GUARDRAILS,
    ]
)
```

**Exercises**

1. If you print `TASK_SPECIFIC_INSTRUCTIONS`, does the role text from `IDENTITY` appear?
2. In what order do the three kinds of content appear?
3. Which customer situations do the sample chats in `EXAMPLES` cover?
4. Which sample shows the assistant declining something, and what does it do next?
5. Which sample sets up a tool call, and what does the assistant ask for?

**Answers**

1. It does not appear. `IDENTITY` serves as the system prompt and is left out of the join, which takes only static context, samples and guardrails.
2. The three static strings of company and product facts come first, the sample chats follow, and the guardrail rules close the prompt. A single space separates the parts.
3. There are five situations: an inquiry about commercial insurance, which Acme doesn't offer; a question on business hours; a shopper asking what car insurance includes; a request to hear about electric car insurance; and a request for a quote.
4. The commercial insurance sample does. The assistant courteously explains that the product isn't available, then points to car insurance and electric car insurance.
5. The quote sample does. The assistant requests the vehicle's make and model, its year of manufacture, the miles driven and the primary driver's age, and says it will use the quoting tool once the customer supplies them.